**Probing a draft for unclear points, assumptions and inconsistencies**

To surface weak spots by hand, a user asks a new Claude conversation (Reader Claude) about unclear wording with "What in this doc might be ambiguous or unclear to readers?", about hidden prerequisites with "What knowledge or context does this doc assume readers already have?", and about conflicts with "Are there any internal contradictions or inconsistencies?" The Claude that helped write the document then asks where Reader Claude erred or struggled, and problem sections go back into refinement. These are steps 3 and 4 of manual Reader Testing in Anthropic's doc-coauthoring skill.